Two people who open the same document with Claude for M365 add-ins that share an add-in ID get the same auto-open setting for the Claude task pane. When their add-in IDs differ, each add-in has a separate value. Seeing the control does not prove that Office will open the pane automatically, because the add-in shows it and writes its value in all installs, whether or not Office supports automatic opening there. In a read-only file the control is missing and the stored setting is not touched. This per-file control is the **In this file** switch under **Auto-open Claude**.